A week after emailing a gym about a cleaning contract, a janitorial company owner drafts a nudge that begins "just following up" and ends by inviting questions. The Slop Test, the reference file Claude is told to check drafts against in the outreach-composer skill of Anthropic's small-business plugin, would cut both lines.

"Just following up" and "just bumping this" go because they say the follow-up has no content. "Let me know if you have any questions" is a filler closer, and the file says to use a real ask in its place. Two other phrases get plainer substitutes. "At your earliest convenience" becomes "when you get a chance." "I'd love to" usually means "I want to," so the file says to write that instead.